**Which credential can read a compliance review case in the Claude API?**

Before reading a case of messages that Anthropic flagged and sent to an organization for review, a developer has to pick a credential for the request. For the Claude API's beta Get Review Case endpoint (`GET /v1/compliance/review/cases/{case_id}`), the kind of key that can make the call is an Admin API key, and the scope that it holds for this purpose is named `read:compliance_review_cases`.